# Code Review: A Script That Queries Claude Tag Usage

The pull request adds a new Python script that builds query parameters for the Claude Enterprise endpoint `GET /v1/organizations/analytics/usage_report`. It is meant to report Claude Tag (Claude in Slack) tokens for one colleague.

```python
path = "/v1/organizations/analytics/usage_report"
params = {
    "starting_at": "2025-12-15T00:00:00",
    "ending_at": "2026-01-10T23:59:59Z",
    "claude_tag_user_ids[]": [claude_ai_user_id],
    "page": "2",
}
```

**`path`.** This is one of the legacy Claude Enterprise usage and cost reports. Because the script is new, it should target `GET /v1/organizations/analytics/usage` in the Usage and Cost Analytics API. Our older jobs can follow "Migrate from the Claude Enterprise usage and cost reports". The remaining comments apply if we keep the legacy call for now.

**`starting_at`.** The value has no timezone, and the parameter must be timezone-aware RFC 3339. It also predates the earliest permitted start, 2026-01-01T00:00:00Z. On the first page the UTC day can be no more than 456 days before the current UTC day. The start is inclusive.

**`ending_at`.** A time in the last second of a minute counts as the start of the next minute, so `23:59:59Z` is read as `2026-01-11T00:00:00Z`. Writing that value directly is clearer.

**`claude_tag_user_ids[]`.** The filter wants a Slack user ID like `U0123ABCDEF`, not a claude.ai one. Note that non-Claude Tag usage never matches, nor does Claude Tag usage not attributed to a single user.

**`page`.** This is not a page number. It takes the opaque cursor from a previous response's `next_page` field, so the first request omits it.

```python
params = {
    "starting_at": "2026-01-01T00:00:00Z",
    "ending_at": "2026-01-11T00:00:00Z",
    "claude_tag_user_ids[]": ["U0123ABCDEF"],
}
```